**`anthropic_skill` file blocks**

`anthropic_skill` is the resource in the Anthropic Terraform provider that publishes a folder of files as a skill. Each file is declared in a `file` block. The block sets `path`, which is the file's path in the skill, and exactly one of two other arguments. `source` gives the path of a file on disk, and binary files work with it. `content` gives text written in the configuration itself.

```hcl
file {
  path   = "my-skill/SKILL.md"
  source = "my-skill/SKILL.md"
}

file {
  path    = "my-skill/notes.md"
  content = "Short notes for the skill."
}
```